**Firewall allowlist for GitHub access from Claude Desktop**

A network team opening outbound HTTPS for GitHub access does not have to add any Anthropic host for GitHub data. On top of the base egress hosts, sign-in by OAuth device flow needs `github.com`, and API traffic needs `api.github.com`. A GitHub Enterprise Server deployment swaps those for the instance's host, while a `ghe.com` tenant swaps them for `<tenant>.ghe.com` and `api.<tenant>.ghe.com`. These requirements apply to the local GitHub connector of Claude Desktop on third-party inference, whose server and sign-in flow both contact GitHub from the user's device.